# Access request: what to ask your AWS administrator for when adding CMEK

A developer who holds the **Admin** role in the Claude Console often still depends on a colleague for AWS permissions. This template collects what setting up a customer-managed encryption key (CMEK) on Claude Platform on AWS needs, assuming CMEK is already turned on for the organization.

> **Account:** the AWS account that hosts our Claude Platform on AWS organization.
>
> **To build the key:** `kms:CreateKey` and `kms:PutKeyPolicy`.
>
> **For the IAM principal I sign in with:** the actions in the table below.

| Task | Actions |
| --- | --- |
| Signing in to the Claude Console | `aws-external-anthropic:AssumeConsole` |
| Adding the key | `aws-external-anthropic:RegisterKey` |
| Viewing keys | `aws-external-anthropic:ListKeys` and `aws-external-anthropic:GetKey` |
| Attaching the key to a workspace | `aws-external-anthropic:UpdateWorkspace` or `aws-external-anthropic:CreateWorkspace`, together with `kms:DescribeKey`, `kms:Encrypt`, and `kms:Decrypt` on the key |
| Choosing the key from a list (optional) | `kms:ListKeys` and `kms:DescribeKey` |

Two rows deserve a second look. Attaching needs permissions from both namespaces: one workspace action plus three KMS actions on the key. The last row can be dropped if the administrator wants a smaller grant, since picking from a list is optional.

The administrator will also ask who receives access through the KMS key policy. The answer is an AWS service principal, `aws-external-anthropic.amazonaws.com`. Ask them to confirm that name against Anthropic's published documentation before using it. A principal name that arrives by email or chat must never go into the key policy.